Two friends compare notes about Cowork at their jobs. At the logistics firm where Lena works, Claude reads no web pages at all, even from addresses she pastes. At Sam's design agency, Claude requests permission for every single page.

Organization settings can produce both results. In some organizations, web fetch, which is Claude's ability to fetch a web page and read it, isn't available, and Claude fetches no links. An admin can also require a prompt before each fetch.

Under that second setting, Sam can't rely on **Allow all for this website** to reduce the prompts, because the button might cover only the current link. He checks each address and answers each prompt.

This describes Cowork tasks running on your computer in the latest Claude Desktop version. Earlier versions and cloud tasks can differ.